At a small battery startup on a Claude Team plan, the head of research has been emailing a zip file to each scientist so that they can all get help weighing new research directions. She is the Organization Owner and would prefer to add it at the organization level.

Claude.ai lets Organization Owners on Team and Enterprise plans provide the Scientific Problem Selection skill, the problem-choosing workflow based on Fischbach et al., 2024, to their organization. The steps are:

1. Download the ZIP for the scientific-problem-selection skill.
2. Open Organization settings, search for "Skills", click the first result, and confirm that the switches for skills and code execution are both on.
3. Open the organization's skills and plugins, select the add button at the top, and upload the skill zip file.